**Things (AppleScript): connecting Claude Desktop to a task manager**

Things (AppleScript) is a Claude Desktop Extension that appears in the Claude marketplace. It links Claude Desktop with Things, an application that the marketplace listing calls "the award-winning personal task manager." The connection between the two programs runs through AppleScript automation, which accounts for the second half of the extension's name.

According to the listing, the purpose of the extension is to let a person create, manage and organize tasks directly from Claude conversations. The features it names are the creation of to-dos, projects, areas and tags, together with managing the task workflow.

This work is carried out through tools, the named operations that the extension makes available to Claude Desktop. Things (AppleScript) provides 21 of them. Two are named for creation and two for updating, and they pair up by the kind of item they address. For to-dos there are `add_todo` and `update_todo`; for projects there are `add_project` and `update_project`.

These four are the only tools among the 21 whose names begin with `add_` or `update_`. The remaining 17 are named for getting, searching or showing items. The listing mentions areas and tags among the things that can be created, but it does not say which tool handles them, and it gives the tools by name only, without parameters.